**Say a Claude API conversation has thinking blocks 1 through 5. Which subsets am I allowed to send back?**

Any contiguous window. Replaying 3, 4, 5 or 1, 2, 3 follows the rule, since you dropped only from the front or the back. Replaying 1, 2, 4, 5 or swapping two blocks does not.

Each thinking block's signature records the previous thinking block, and preserved thinking's chain check fails when a block is removed from the middle or moved while the rest of the prefix is intact. The kinds are `predecessor_missing` and `predecessor_reordered`, and the header reads `kind=predecessor_missing; pattern=not_applicable`.

When you are forced to strip blocks, make the strip deterministic and record it so that it replays identically.